**Q: I'm on the Max plan and a vendor gave me a URL for their MCP server. Where do I paste it in Claude?**

Add it as a custom connector, which links Claude to a remote MCP (Model Context Protocol) server. On an individual Pro or Max plan:

1. Go to the connectors page.
2. Click "+ Add", then "Add custom connector."
3. Enter the server URL exactly as the provider documents it, including any path, for example `https://example.com/mcp`. Click "Continue."
4. Check the name Claude filled in. This is the name shown in the connectors list.
5. Check the option under Sign-in method, and change it if the server needs something different.
6. Click "Add."

Keep the path in step 3: if the vendor documents a URL ending in `/mcp`, enter that part too.